**Retention of chats, files, and projects in the Compliance API**

*I heard the Compliance API keeps everything for six years, so our chat content is safe for eDiscovery even with a shorter policy. Correct?*

That 6-year figure covers Activity Feed records, not chat content. Chat, file, and project content that you retrieve through the Claude Compliance API follows your organization's claude.ai retention policy, which your organization controls. A user can also delete it sooner.

If the policy is shorter than your eDiscovery horizon (how far back you must be able to produce records), export chat and file content before the retention window expires. Once retention has removed content, the Compliance API can't return it.